Late on a Friday, Kofi repairs a bug in the Anthropic SDK for TypeScript. He patches the spot where he found it, adds no test, and types out by hand a set of field names that already exist in machine-written code. Before asking for review, he checks what might be held against him.

`REVIEW.md` in anthropics/anthropic-sdk-typescript lists three matching items, each reported as Important. One is a fix made to one copy of logic that exists more than once. Another is a behavior change with no test that fails before it and passes after. The last is a hand-written list of fields, variants or names that generated code also carries, where a missed member would cause a bug, with no tripwire test.

Kofi searches for other copies and fixes them, writes the fail-then-pass test, and adds a tripwire test, since an omitted field would break his code.